**Q: Two near-identical contractor names in my ledger. Does tax-prep combine them?**

It does not. The tax-prep skill in Anthropic's small-business plugin tells Claude not to merge payees automatically. A payee is a person or business that received a payment, and payee-level payment detail is what the skill's 1099 path is built from. When two names look alike, they are flagged so that a human can decide whether they belong together. The skill illustrates this with the same name written with and without a middle initial: "John Smith" and "John A. Smith" get flagged for a human instead of being combined by Claude.